**Network reachability for Claude custom connectors**

A custom connector links Claude to a remote Model Context Protocol (MCP) server by URL, and the connection originates from Anthropic's infrastructure. For that reason, the server has to be reachable by Claude from the public internet on port 443. When the server isn't open to the internet, the options are an MCP tunnel (for a private network, on an Enterprise plan) or allowing Anthropic's outbound IP ranges through a firewall.